Before forwarding anything to her accountant, Priya, who owns a yoga studio, wants to look over the month's results on screen. She never stated a format preference during this conversation.

Beyond the xlsx and PDF files, the month-end-prep skill in Anthropic's Small Business plugin tells Claude to deliver the close as a page as well. Claude checks the `Output preference` stored in the `## Business context` block and is told never to default to a markdown file.

The default is a visual artifact, meaning the close rendered as an HTML page in the house style. It adds to the chat summary and the files and never replaces them. A "Best for skill" preference gets the same visual artifact, because the close is reviewed on screen before the packet goes to the accountant.